**The Airwallex Plugin in the Claude Marketplace**

Airwallex appears as a plugin in the Claude marketplace on claude.com, where its tagline is "Manage global finances." The listing invites users to "bring Airwallex's global financial capabilities to Claude" and describes two kinds of use: operating an account and building an integration.

The first use concerns day-to-day account work. According to the listing, a user can orchestrate actions across an Airwallex account in plain language. Three examples are given: setting up invoices from a PO (purchase order), onboarding suppliers from invoices, and checking the current cash position across currencies. The listing follows these with "and more," so the three are illustrations and do not mark the limit of what it claims.

The second use is aimed at people who build on Airwallex. The listing says that connecting Airwallex's documentation to Claude helps users build and debug their integration, and that this connection allows Claude to implement integration best practices.

Alongside these descriptions, the listing names the plugin's tools, the individual operations that the plugin offers. Several of them are lookups whose names begin with `get_` or `list_`. For accounts and currencies there are `get_account_balances`, `get_account_details`, `list_balance_history` and `get_fx_rate`, where FX stands for foreign exchange. By their names, these four sit closest to the cash position example, since they refer to balances, balance history and exchange rates. Two further lookups, `list_billing_coupons` and `list_billing_customers`, belong to the billing side of the plugin.